A garden-center chain's developer creates a plant-care plugin from a script, sets no access rules, and is surprised that staff can already request it. The plugin inherited its access. A Claude Enterprise plugin created through the Plugins API starts with no installation settings of its own, so its organization-wide value is the default of its marketplace, the container it lives in. Someone had set that default to `available`. With no default set, the value would be `not_available` and the plugin would be hidden.

`GET /v1/organizations/plugins/{plugin_id}` shows the value in `organization_installation_preference`, with `organization_installation_preference_inherited: true` while it comes from the marketplace default. Setting an organization-wide value with `POST /v1/organizations/plugins/{plugin_id}/installation_settings/{target}` ends the inheritance. A `DELETE` of that organization-wide setting returns the plugin to the marketplace default.